**`slch_` IDs: obtaining one, and the fallback**

`slch_` is the prefix of the ID that a channel read takes in the Claude Tag API (beta, Claude Enterprise organizations only). You obtain it through a lookup by Slack ID. For a Slack Enterprise Grid, try the lookup with the Grid's ID as well. Should every attempt come back empty, switch targets: read the workspace that the channel belongs to, with inherited values, in place of the channel.